Web designer Tomás takes screenshots of layout bugs on his Windows laptop and wants to hand them straight to Claude Code from the clipboard. A colleague on another operating system told him to press Ctrl+V, which is not the default key on his machine.

The action is `chat:imagePaste`, which pastes an image from the clipboard into Claude Code's main chat input, the `Chat` context. Its default key depends on the platform. It is Ctrl+V in general, and Alt+V on Windows and WSL. On WSL, both shortcuts are bound by default.

Tomás copies the screenshot and presses Alt+V when running Claude Code on Windows. When he works in WSL, either Ctrl+V or Alt+V is bound to the action. He can also map another key to `chat:imagePaste` in a `Chat` block of `~/.claude/keybindings.json`.